**Comment-driven editing in Claude for Word**

Comment-driven editing is a feature of Claude for Word, the Microsoft Word add-in generally available on Pro, Max, Team, and Enterprise plans. Claude reads the comment threads in a document, understands which text each thread is anchored to, and can work through them one by one. For each comment, it edits the anchored passage and replies to the thread with a note explaining what it did. A typical prompt is "Work through my open comments."